**Q: Can I tell Code Review to quiet down? We get too many nits and comments on files nobody hand-edits.**

Yes. Write the instructions in the root `REVIEW.md`, the review-only instruction file for Claude Code's Code Review, then merge it into your default branch and protect that branch. When a review reads the copy on a protected default branch, it honors root-file instructions that:

* lower a finding's severity
* exclude paths, files, or classes of issue
* cap nit comments

```markdown
# Review instructions

Report at most five Nits per review.

Skip files under `generated/`.
```

Put exclusions and Nit caps in `REVIEW.md` or a file beside it, not in an included skill. The change must be merged first, because Code Review never reads `REVIEW.md` from the pull request's own changes.